**`/model` after a refusal on Bedrock, Agent Platform, or Foundry**

The `/model` command changes the model a Claude Code session runs on. On Amazon Bedrock, Google Cloud's Agent Platform, and Microsoft Foundry, it is the step to take when a request flagged by a safety classifier ends with a refusal rather than re-running on a fallback model. Run `/model`, switch to another model, and retry the request.